**When enforcement actions are momentarily unreadable**

It can happen that a user profile's enforcement actions cannot be read for the moment. If that occurs during a Claude API List User Profiles call (`GET /v1/user_profiles`) that filters by enforcement status through `enforcement_status[]`, the call fails, and the error it reports is `overloaded_error`. A request such as the following is subject to this failure:

```http
GET /v1/user_profiles?enforcement_status[]=banned
```